Two records in Fatima's configuration store are both labeled "staging", and her cleanup notes no longer make clear which Anthropic-assigned route each one refers to. She had been using the friendly label as the lookup key for the routes that carry her team's MCP (Model Context Protocol) traffic.

The right key is the `id` field of the `BetaTunnel` object, the object that the Claude API's Tunnels API returns when `POST /v1/tunnels` creates an MCP tunnel. The `id` is a string, it is the tunnel's unique identifier, and it is prefixed with `tnl_`. The `display_name` field is only a human-readable name and can be null.

Fatima should store `id` at creation time, and she can recognize tunnel identifiers in her logs by the `tnl_` prefix. The Tunnels API is a research preview that requires `anthropic-beta: mcp-tunnels-2026-06-22` and may change without a deprecation period.